**Q: One of my skills fires on unrelated requests and another never fires at all. Can skill-creator help with that, or does it only test output quality?**

It can help, through description tuning. Both symptoms match what Anthropic describes for Agent Skill descriptions: one that is too broad causes false triggers, and one that is too narrow means the skill never fires. Anthropic notes that description precision becomes critical as your skill count grows, and that output quality only matters if the skill triggers when it should. Since the update announced on March 3, 2026, skill-creator analyzes your current description against sample prompts and suggests edits that cut both false positives and false negatives, aiming for more reliable triggering.